A municipal archive is preparing 130,000 scanned council-minute pages for keyword tagging by Claude. The plan on the whiteboard says: submit everything as one job on the first of the month, then pick up the output five weeks later when the cataloguer returns from leave.

The Message Batches API, which processes Messages API requests asynchronously, suits the job, but both halves of that plan break its limits. A single batch holds up to 100,000 requests or 256 MB. With 130,000 pages the work needs at least two batches, and more if the scans push a batch past 256 MB before the request count is reached.

Results stay available for 29 days, counted from the batch's creation rather than from its completion. Five weeks is 35 days, so a script should download and store the results soon after processing ends.